Two apps at a property-maintenance firm share one remote tool server. The tenant app should see only a couple of tools, and the staff app should see everything except a few. The developer keeps two long lists of permitted tool names in sync by hand, using `tool_configuration.allowed_tools` under the deprecated beta header `mcp-client-2025-04-04`.

Version `mcp-client-2025-11-20` of the MCP connector, the beta Messages API feature for reaching remote Model Context Protocol (MCP) servers, is more flexible. Tool settings move into MCPToolset objects in the `tools` array, and this pattern supports allowlisting, denylisting, and per-tool configuration. The staff app can denylist the unwanted tools, while the tenant app uses an allowlist:

```json
{
  "type": "mcp_toolset",
  "mcp_server_name": "example-mcp",
  "default_config": { "enabled": false },
  "configs": {
    "tool1": { "enabled": true },
    "tool2": { "enabled": true }
  }
}
```

Here `default_config` disables the server's tools, and `configs` holds settings for individual tools.